When a robotics company splits its firmware codebase in two, release manager Owen has to see which repos his team's Claude setup refers to and bring that up to date. He assumes there is a paginated listing with an ID for each repo.

Claude Tag handles this per bundle instead. In the Anthropic TypeScript SDK, a bundle's repositories are reached through `client.beta.organization.claudeTag.bundles.repositories`, a beta resource whose only methods are `retrieve` and `update`. There is no `list`, `create` or `delete` on it. Both methods are addressed by bundle ID and use `/v1/organizations/claude_tag/bundles/{bundle_id}/repositories`, with GET for reading and POST for changing.

```typescript
const repos = await client.beta.organization.claudeTag.bundles.repositories.retrieve(bundleID, { ...params });
const updated = await client.beta.organization.claudeTag.bundles.repositories.update(bundleID, { ...params });
```

Either way, Owen receives a `BetaClaudeTagBundleRepositories`. `params` stands for the request parameters.